**Our Claude Tag organization total is higher than the channel rows add up to. Where could the extra come from, and can I shut it off?**

One source is one-to-one direct messages from Slack members who haven't connected a Claude account. For a limited time, members other than Slack guests can DM Claude Tag on your organization's usage balance. That usage counts toward the organization-wide limit but doesn't show in the per-channel breakdown on the Usage page.

Any one of these stops those DMs:

- Turn off Allow direct messages.
- Limit Who can tag Claude to your organization.
- Switch Claude Tag off for the workspace.

Group DMs follow the same toggle and setting and also stop where the workspace is switched off, so expect them to be affected.